# Code review: a managed sandbox network policy for Claude Code

A pull request proposes this `managed-settings.json` for a fleet that runs Claude Code v2.1.283 or later. Managed settings are the policy an organization deploys to developers' machines.

```json
{
  "sandbox": {
    "enabled": "true",
    "failIfUnavailable": "always",
    "network": {
      "allowedDomains": ["example.com"],
      "deniedDomains": "example.org",
      "allowManagedDomainsOnly": true
    }
  }
}
```

**`"enabled": "true"`** works, since a quoted `"true"` or `"false"` counts as the Boolean it spells. Expect a notice in `/status` that asks for the quotes to be removed, not a warning. Please remove them.

**`"failIfUnavailable": "always"`** isn't a Boolean. Claude Code drops it rather than assuming `true`, so that an unreadable value never blocks sessions from starting across the fleet.

**`"deniedDomains": "example.org"`** is the blocking problem. A `sandbox` list outside `credentials` that isn't an array, or that holds no valid entry, doesn't apply at all. A single bad entry in a proper array would be dropped with the rest retained. The mistake also spreads: while `network.deniedDomains` or any of its entries is invalid, Claude Code withholds `network.allowedDomains`, so the managed allowlist grants nothing and `example.com` isn't allowed by it. The filesystem lists behave alike, because an invalid `filesystem.denyRead` or `filesystem.denyWrite`, or a bad entry in either, withholds both `filesystem.allowRead` and `filesystem.allowWrite`.

**`"allowManagedDomainsOnly": true`** is in the right file, as only a managed source can set it. Any settings level may define `sandbox.network.allowedDomains`, but this key makes the sandbox's network allowlist honor managed allow entries alone, such as `allowedDomains` and `WebFetch(domain:...)` allow rules. Other domains are blocked automatically for sandboxed commands.

Requested change: write `deniedDomains` as an array.